**Where and how to confirm that a gateway rollout works**

An administrator who tests from the gateway host skips the network path that Claude Code developers actually use, so verification of an LLM gateway rollout belongs on a developer machine. From there, the goal is to confirm that the endpoint answers, that streamed events pass through, and that the model name is routed to an upstream model. The check that covers all three at once is a streaming request, sent once per model name.